# How to export every member's monthly usage with the Claude for Government Analytics API

These steps assume the **Analytics API** setting is on and you hold an admin API key created with **Usage and cost reports**. The API is in beta, so each request needs the `anthropic-beta` header.

1. Request the first page.

```bash
curl --globoff \
  -H "x-api-key: <your-admin-api-key>" \
  -H "anthropic-beta: analytics-usage-cost-2026-08-24" \
  "https://<claude-for-government-host>/gateway-api/v1/organizations/analytics/usage?group_by[]=actor&limit=1000&starting_at=2026-10-01T00:00:00Z&ending_at=2026-11-01T00:00:00Z"
```

   The path has to end in `/usage` or `/cost`. A 404 `no such Analytics API endpoint` points to the path.

2. Check `has_more`. If it is `true`, send the identical URL with `&page=` and the `next_page` value appended, which fetches the next 1,000 members. You may alter `limit` between pages and nothing else. Forgetting `page` gives you page one again.

3. If the API answers 400 `cursor_param_mismatch`, remove `page` and begin again at the first page.

4. Pace the calls. An organization can send about 60 requests per minute across all of its keys, with four in progress at once, and going over either limit returns 429. For a 429 or 503 coded `rate_limited`, `too_many_in_flight`, or `reports_unavailable`, pause for the seconds given in `Retry-After`, then resend.

5. Shrink queries that are too big. A 400 `query_too_large` needs a shorter range. A 504 `query_timeout` needs a shorter range or fewer group-by fields. A 414 appears when the URL exceeds 8 KiB or holds more than 256 query parameters; send fewer values, spread over several requests.

6. Record failures. Error bodies are JSON, and their `error` object has a `message` and sometimes a `code` and a `request_id`. Keep the `request_id` to give your Anthropic representative.